# Conventional Practice Compared With Headstart's Approach

Anthropic's case study on Headstart, an AI-native software development company that builds client software with Claude, sets the firm's methods against more familiar ones. The table collects those contrasts as the case study reports them.

| Area | The alternative | Headstart |
|---|---|---|
| Quoted timeline | Industry standard | 10x faster, and consistently delivered |
| One client project | 4-8 months, as estimated by the client's CTO | Finished in two weeks |
| Billing | Hourly | Flat fee, with efficiency gains passed on to clients |
| Working tool | AI-integrated code editor | Claude's native interface |
| Growth | Scaling linearly with headcount | Exponential productivity gains from tools like Claude (a stated goal) |

The timeline and billing rows are linked, since the case study says the speed is what allows the flat-fee model.

On tooling, co-founder Nicole Hedley has access to AI-integrated code editors and still chooses Claude's own interface. She said she much prefers Anthropic's UX (user experience) and finds it "so much easier and faster to use through the Claude UX than through a code editor." Working with individual files, copying and pasting easily, and Claude's responsiveness are the qualities she values.

The last row describes an aim: Headstart wants to remain "AI-native" as it grows. Hedley does not expect engineering skill to lose value under that model. "My hypothesis is software engineers will be way more expensive, and the expertise will be more important with what good looks like, and how to plug the pieces together," she said.